**Q: I get that there's a suggested tokens-per-minute figure per developer for Claude Code, but how do I turn it into the number I actually ask for?**

Multiply the recommended per-user TPM (tokens per minute) for your team size by your headcount. Take a Claude Console organization with 200 Claude Code users: that size falls in the 100-500 band, which suggests 15k-20k TPM each, so it might request 20k per user. The arithmetic is 200 × 20,000, or 4 million TPM in total.

Adjust upward if you expect unusually heavy simultaneous use. A live training session where a large group runs Claude Code at the same moment is the typical case, and it may call for a higher TPM allocation per user.